A ferry operator's timetable assistant has to start sending Claude API requests with API version `2026-10-21`. The Go developer assigned to it checks the project and sees that the Anthropic Go SDK import paths don't end in `/v2`.

The fix is an upgrade to major version 2 of the SDK. Requests use the API version that was current when the SDK's major version was released, and 2.0.0 is the first release to use `2026-10-21`. Major version 2 has its own module path, `github.com/anthropics/anthropic-sdk-go/v2`, which is installed with `go get`:

```bash
go get github.com/anthropics/anthropic-sdk-go/v2
```

The imports then use that path:

```go
import (
	"github.com/anthropics/anthropic-sdk-go/v2" // imported as anthropic
	"github.com/anthropics/anthropic-sdk-go/v2/option"
)
```

The library requires Go 1.25+, so the developer also confirms the toolchain version. Anthropic's guide "Migrating to API version 2026-10-21" explains how to upgrade.